**Q: I run Claude Code in `bypassPermissions` mode inside a throwaway container, and it still stops me on some `rm` commands. Can I switch that off?**

Yes. Those stops come from the critical-path check, which guards targets such as your working directory itself. Start Claude Code with `CLAUDE_CODE_EVEN_MORE_DANGEROUSLY_SKIP_PERMISSIONS=1` in its environment, and Bash `rm` and `rmdir` commands aimed at critical paths run with no prompt in `bypassPermissions` mode. You need Claude Code v2.1.311 or later.

The cost is a safety prompt for destructive deletes. With the variable set, a command like `rm -rf ~` can go through without anyone asking you. Use it only in an isolated environment whose contents you can afford to lose.